`latency_s`, `tool_calls`, `web_searches` and `usage` are the side-channel performance keys that the full viewer of a `/claude-api build-eval` report draws as default columns for a Claude app. It matches them by exact name on each `results.jsonl` row, with `usage` shaped as:

```
usage: {input_tokens, output_tokens, cache_read_input_tokens, cache_creation_input_tokens}
```

If the runner skipped some of these, or other per-case fields are more meaningful for the flow, a `perf_fields` list in `_state.json` declares the ones to show, so the table does not fill with zeros.